**Review comments: proposed custom request headers for Inference hooks**

A Claude Enterprise team wants its AI security server, which returns allow or deny verdicts for Inference hooks, to authenticate the caller. The proposal lists four **Custom request headers**:

```text
X_Caller_Token
X-Anthropic-Tenant
webhook-key
X-Forwarded-For
```

**Count.** Four is well inside the limit of 16 static headers, all of which accompany every verdict request.

**`X_Caller_Token`.** Names use standard HTTP token characters with hyphens, not underscores. Write `X-Caller-Token`.

**`X-Anthropic-Tenant`.** The `X-Anthropic-*` prefix is reserved, so choose another name.

**`webhook-key`.** This falls under the `webhook-*` signature headers, which are also reserved.

**`X-Forwarded-For`.** Client-address headers such as `X-Forwarded-*` are off limits. When renaming, also avoid proxy headers, cookie headers, and request-framing headers such as `Host` and `Content-*`.

**Values.** Confirm that each one is printable ASCII, and keep your own copy. Values are stored encrypted and are never displayed after saving; only the names remain visible. Saving a change to any header means typing every value again. A new endpoint URL wipes all stored values, which keeps credentials from reaching a new destination, so they must be re-entered.

**Test plan.** The proposal says to save the headers, come back later, and click **Test connection**. That test sends a synthetic prompt using the URL and headers sitting in the form at that moment, not the saved ones, so re-enter the stored values first. A successful run reports whether the server allowed or denied the test prompt, which exposes a deny-everything default before enforcement starts. It also gives the round-trip time Anthropic measured for that single request over a new connection, handshake included.